**Worked example: a local GitHub MCP server in Python**

Suppose a developer builds an MCP server that connects a desktop application to GitHub for one user. The steps below apply the best practices reference from the mcp-builder skill in Anthropic's anthropics/skills repository.

**Server name.** Python servers take the form `{service}_mcp`, lowercase with underscores, so this one is `github_mcp`. Written in Node or TypeScript, it would follow `{service}-mcp-server`, lowercase with hyphens, and become `github-mcp-server`.

**Tool name.** The tool that opens an issue is called `github_create_issue`, which fits the snake_case format `{service}_{action}_{resource}`. Plain `create_issue` is rejected because the server may be used alongside other MCP servers.

**Tool design.** The tool stays focused and atomic. Its description covers its functionality narrowly and unambiguously, and precisely matches what it actually does. The developer also provides the four annotations that help clients understand its behavior: `readOnlyHint`, `destructiveHint`, `idempotentHint` and `openWorldHint`.

**Readable output.** With `response_format="markdown"`, typically the default, a tool that returns data formats it for people. It uses headers and lists, turns timestamps into a human-readable form, puts IDs in parentheses after display names, and drops verbose metadata. The tool supports JSON output as well.

**Transport.** A desktop integration with a single user and a single session calls for stdio, which communicates over standard input and output. The client runs the server as a subprocess, with no network configuration. The developer directs all logging to stderr, because stdio servers should not log to stdout.